**In one line, what am I aiming for when authoring an Agent Skill?**

*Team lead here. I need something short for our contribution checklist.*

Aim for a Skill that is concise, well-structured, and tested with real usage. Those three qualities define a good Agent Skill, and they serve one goal: Claude can discover the Skill and use it effectively.

For a checklist, each quality can become a prompt. On conciseness, ask whether the Skill adds only context that Claude lacks. On structure, a basic check is that `SKILL.md` has its two required YAML frontmatter fields, `name` and `description`. On testing, ask whether the Skill has been tried in real usage, with all the models the team plans to use it with.